**Q: How does `/explore-data` judge whether a table is fresh?**

It uses a timeliness assessment, one of four areas in the Quality Assessment Framework of the `/explore-data` skill. That skill profiles tables and files and ships in the data analyst plugin of Anthropic's knowledge-work-plugins GitHub repository. The assessment consists of four questions:

1. When was the table last updated?
2. What is the expected update frequency?
3. Is there a lag between event time and load time?
4. Are there gaps in the time series?

The third question compares when something happened with when its record was loaded.